**Worked example: preparing for two piano students with Sight Reading**

Suppose a piano teacher has added Sight Reading, a plugin from the Claude marketplace, and has two students to prepare for.

**A beginner who needs reading practice.** The first student has just started lessons and needs unfamiliar music to play at first sight. Sight Reading writes new exercises on demand at six levels, from first lessons to intermediate. Its `piano-exercises` skill numbers those levels 1 to 6, covering first lessons to about four years of playing, so the teacher chooses level 1. Two things come back. One is a PDF to print, with the exercises engraved, that is, set in finished notation. The other is a page that plays the exercises aloud.

**A student struggling with a piece.** The second student is working on an assigned piece and having trouble with it. Here the teacher turns to the `piano-lesson-plan` skill, which works for any piece. The teacher can explain what the student is like and what the problems are, or attach the score as a PDF or as MusicXML, a file format for music notation. From that, the skill plans the lesson and the student's practice for the week.

**What appears on the materials.** The PDFs and pages that Sight Reading produces carry a SightTune credit and mention SightTune's iPad app. The beginner's printable PDF and playback page both include them.